**Agent loop (browser use): the four steps**

The agent loop for the Claude API's browser use tool is code in your application, since Anthropic runs no browser actions.

1. Send a request whose `tools` include `browser_toolset_20260801`, optionally with other tools, and a prompt about webpages.
2. Receive member calls, the individual browser operations, with `stop_reason: "tool_use"`.
3. Execute them in your browser and send back the results.
4. Go back to step 3 whenever more calls arrive, and stop once Claude writes a text reply for the user.

The tool isn't currently available in Claude Managed Agents.